**Comparison: the three doceditor skills in ONLYOFFICE Developer Tools**

The ONLYOFFICE Developer Tools plugin on the Claude marketplace includes three skills with similar names and different jobs.

| Skill | Subject | Version given |
|---|---|---|
| `doceditor` | The ONLYOFFICE Document Editor's own API contract | v8.2.0+ |
| `doceditor-integration` | Generating a whole Document Editor sample or demo integration from scratch | v8.2.0+ |
| `doceditor-plugins` | Plugins that run inside the ONLYOFFICE Docs editors | v10.0.0 |

`doceditor` deals with the API itself. Its guidance covers embedding the editor via `DocsAPI.DocEditor`, putting together the config/document/editorConfig/events payload, and implementing the `callbackUrl`.

`doceditor-integration` works at the scale of a complete project. It addresses project scaffolding and the decision between a reusable backend and a sample UI.

`doceditor-plugins` looks inside the editors. The plugins it describes are HTML/JS add-ons that have a `config.json`, an `index.html` and `window.Asc.plugin`, and they add elements such as a toolbar button or a side panel.

The versions differ in form as well as number. Both `doceditor` and `doceditor-integration` are marked v8.2.0+, whereas `doceditor-plugins` is marked v10.0.0 with no plus sign. A question about the embedding payload therefore belongs to `doceditor`, a request for a full demo project to `doceditor-integration`, and a new toolbar button in the editor to `doceditor-plugins`.